For a unit test, a developer on a lab-instrument dashboard needs a realistic sample of what arrives when the server blocks her agent's destructive shell command. She would rather not provoke one in a live session.

In Claude Managed Agents, a call denied under the `auto` permission policy, where the server evaluates each call, produces an `agent.tool_use` event like this:

```json
{
  "type": "agent.tool_use",
  "id": "sevt_01pqr...",
  "name": "bash",
  "input": { "command": "rm -rf /workspace/reports" },
  "evaluated_permission": "deny",
  "evaluation": {
    "type": "auto",
    "evaluated_permission": { "type": "deny", "reason_code": "high_risk" }
  },
  "processed_at": "2026-03-25T14:05:12Z"
}
```

The reason code `high_risk` means that the server evaluated the call as high-risk and denied it. The top-level `evaluated_permission` is a string, while the one inside `evaluation` is an object. Her test should expect that the tool did not run, the session keeps running, and the client cannot override the denial.